**Getting only the transcription, with no commentary**

*When I have Claude transcribe an image, I want the bare result so I can save it straight to a file. How should I word the prompt?*

End the instruction with an output restriction. Several prompts in the Claude Cookbook recipe "How to transcribe documents with Claude", whose notebook uses `claude-opus-5-5`, close this way:

- "Only output the code." for code in a screenshot
- "Only output the text and nothing else." for handwritten notes
- "Only output the JSON and nothing else." for an org chart conversion

In each of those examples, Claude's recorded reply held only the requested content, without commentary. The sentence goes at the end of the text block that accompanies the image.